**Q: I took the 4D Framework for AI Fluency to be a flat list of four separate skills. Is there any structure connecting them?**

There is. The framework pairs its four competencies into two loops, and each loop works at a different level.

The Delegation-Diligence loop guides higher-level decisions about when to use AI. It joins deciding what work belongs to humans versus AI (Delegation) with taking responsibility for how you use AI (Diligence).

The Description-Discernment loop guides effective day-to-day interactions with AI. It joins communicating effectively with AI systems (Description) with critically evaluating the AI's work (Discernment).

A question such as "should AI be involved in this task at all?" therefore falls under the first loop, while working with AI on the task falls under the second. Claude Academy's AI Fluency for K-12 Educators course presents the framework this way.